**I'm new to global health data and noticed a Demographic and Health Surveys listing on the Claude marketplace. How much ground does the program behind it actually cover? A handful of countries?**

Far more than a handful. According to that listing, the Demographic and Health Surveys (DHS) Program spans more than 90 countries and 450+ household surveys. The listing describes those surveys as nationally representative and gives their subject matter as population, health, and nutrition. The MCP offered in the listing reaches this material through the DHS Program's public aggregate-indicator API, and its tools include `list_dhs_countries` and `list_dhs_surveys`.